Attach Bundle, the Claude API's beta Claude Tag endpoint, can be called with curl as shown here to attach a Bundle to a Slack channel. `$BUNDLE_ID` holds the Bundle's identifier (prefix `capp_`). The JSON body places `slack_channel_id` and `type` at its top level, with no wrapping object around them.

```bash
curl https://api.anthropic.com/v1/organizations/claude_tag/bundles/$BUNDLE_ID/targets \
    -H 'Content-Type: application/json' \
    -H 'anthropic-version: 2026-10-21' \
    -H 'anthropic-beta: experimental-claude-tag-2026-10-21' \
    -H "Authorization: Bearer $ANTHROPIC_API_KEY" \
    -d '{
          "slack_channel_id": "slch_01SvpyRQK3nN6eH9uhRA7n1q",
          "type": "slack_channel"
        }'
```